`componentRegistry` is the object in `client/components/custom/ComponentRegistry.ts` that lists the custom React components of the email-agent demo (anthropics/claude-agent-sdk-demos). Each entry maps a string key to a component. Registering a new component means importing it into this TypeScript file and adding an entry, as with `'my_component': MyComponent` beside the Task Board entry.

```typescript
// client/components/custom/ComponentRegistry.ts
import { MyComponent } from './MyComponent';

const componentRegistry = {
  'my_component': MyComponent,
  'task_board': TaskBoard,
  // ... other components
};
```